**How do I set a thinking budget on Claude Haiku 5.5?**

*I'm just getting started with the Claude API in TypeScript and picked Haiku 5.5. I wanted to enable thinking with a small `budget_tokens` value. What number should I choose?*

There is no number to choose, because Claude Haiku 5.5 does not take a thinking budget. A request that includes `budget_tokens` returns a 400. The only thinking mode on Haiku 5.5 is adaptive thinking, written as `thinking: { type: "adaptive" }`. It is on by default, so you don't need to add anything to the `client.messages.create` call to enable it. If you copied `thinking: {type: "enabled", budget_tokens: N}` from an example, that form is for older models and should be removed.